**Fallback ran, and the request was still declined**

Fallback sends a refused Claude API request on to another model, yet a response with `stop_reason` set to `refusal` can still reach the application. The response itself holds the clues to the cause. Once the cause is known, the developer's code can try a different model if the category of the refusal permits it. The likeliest explanation is that all the models turned the request down. What comes back then is the final model's refusal, and the field identifying that final model is `model`.